`CLAUDE_CODE_STOP_HOOK_BLOCK_CAP` is the Claude Code environment variable that limits how many times in a row a Stop or SubagentStop hook may block a turn from ending. Past the limit, Claude Code overrides the hook and ends the turn anyway. The default is 8, and `0` disables the cap. Raise the number when your hook legitimately needs more iterations to resolve.

```bash
export CLAUDE_CODE_STOP_HOOK_BLOCK_CAP=20
claude
```